A trainer who runs live software demos wants an AI agent to click through a Windows program while an audience watches. His concern is pacing: if long pauses fall between steps, the room will lose the thread.

The Windows-MCP listing in the Claude marketplace gives a figure for this under "Real-Time Interaction." It states that typical latency between actions ranges from `0.2` to `0.9` seconds. Latency here is the delay between one action and the next. The listing attaches conditions to the range: the delay depends on system load, on the applications that are active, and on LLM inference speed, which is how quickly the language model produces its output. Because the range is described as typical, the trainer treats it as a guide for his own laptop and not as a fixed guarantee.